**Stopping plugin hooks on SSH hosts**

Administrators of third-party (3P) Claude Desktop deployments got two places to halt plugin hooks over SSH in v7.37095.0, released 2026-11-24. Acting on the host stops the hooks there. Acting on a person's computer prevents plugins' `hooks` folders from reaching SSH hosts, and those hooks cease on that computer too. Both use one key in Claude Code's managed settings, `allowManagedHooksOnly`, with the value `true`. When the settings file is new, the merge line preserves Desktop's policy:

```json
{
  "allowManagedHooksOnly": true,
  "parentSettingsBehavior": "merge"
}
```